`Workspace limit reached` is the message of the `400` error that Claude Platform returns when you create a workspace in an organization that is already at its maximum. By default that maximum is 1,000 workspaces. Two kinds are left out of the count: archived workspaces and the organization's default workspace. An organization that needs a higher number contacts its account team.